**Printing one `anthropic.messages.create` span to your terminal**

One printed span is enough to see what OpenTelemetry tracing of the Anthropic Python SDK produces. You need no observability platform for it, only a tracer provider (the object that creates spans) whose exporter writes to the console. That exporter is `ConsoleSpanExporter`, wrapped in a `SimpleSpanProcessor`. The client takes no tracing arguments, and the one request below results in one `anthropic.messages.create` span.

```python
from anthropic import Anthropic
from opentelemetry import trace
from opentelemetry.sdk.trace import TracerProvider
from opentelemetry.sdk.trace.export import ConsoleSpanExporter, SimpleSpanProcessor

provider = TracerProvider()
provider.add_span_processor(SimpleSpanProcessor(ConsoleSpanExporter()))
trace.set_tracer_provider(provider)

message = Anthropic().messages.create(
    model="claude-opus-5-6",
    max_tokens=1024,
    messages=[{"role": "user", "content": "Name three rivers."}],
)
print(message.content)
```